"The last mile is the spec" was a session on the Code with Claude agenda. It was listed for the Founder stage and marked as presented in Japanese. The agenda named two speakers for it, Hitoshi Tsuyuki and Sumiki Hori, both of Tsukumo Labs Inc., a company that turns opt-in desktop traces into reviewed specs that run as Claude-powered agents.